The `strict` field of a Claude Code marketplace entry decides whether the entry may add components to a plugin that has its own `plugin.json` manifest, and it defaults to `true`. Its reach does not extend to certain metadata. When a plugin has both a marketplace entry and a manifest, `defaultEnabled`, the display fields such as `displayName`, `version` and `name` follow a fixed precedence that stays the same whichever way `strict` is set. The entry wins for `defaultEnabled` and the display fields, the manifest wins for `version`, and differing `name` values are each used for a separate purpose.